`display: "titles"` requests thinking titles from the Claude API, and they take the place of summaries in that request. Their use on Claude Opus 5.6 and Claude Sonnet 5.6 is to show users what Claude is working on during its thinking. Summaries can't do that job on those two models, since a block's summary comes only when its reasoning is done. In a stream, each `thinking_delta` event that has text carries one title.